**`claude purge` in Claude Code**

`claude purge` is a command you run in your shell to delete a Claude Code project's transcripts, prompt history, and related state.

```bash
claude purge
```

It leaves some things behind. Images and large text that you pasted survive the purge and stay until the retention sweep deletes them by age. To remove them earlier, delete `~/.claude/paste-cache/` and also the `images/` folder of each session, found under Claude Code's temp directory.